**Could someone paste a minimal TypeScript logging hook for Claude's browser toolset, imports included?**

This one targets the browser toolset in Anthropic's TypeScript SDK, currently in beta. `MyBrowser` is your driver class and `log` is your logger.

```typescript
import type { BetaToolsetCallContext } from "@anthropic-ai/sdk/helpers/beta/toolsets";
import type {
  BetaBrowserMemberInput,
  BetaBrowserMemberName
} from "@anthropic-ai/sdk/resources/beta";

class LoggedBrowser extends MyBrowser {
  protected override async execute(
    ctx: BetaToolsetCallContext,
    name: BetaBrowserMemberName,
    input: BetaBrowserMemberInput
  ) {
    const result = await super.execute(ctx, name, input);
    log.info(`${ctx.toolUse?.id ?? "-"} ${name}`);
    return result;
  }
}
```

The method is `protected override async`, and it awaits `super.execute`. The context type comes from the helpers path, while the name and input types come from `resources/beta`. `ctx.toolUse?.id ?? "-"` supplies a dash when there is no `toolUse`. Since overriding `execute` marks every member as implemented, turn off the ones `MyBrowser` can't serve through `configs`.